"Should this happen because I asked about something, or because something happened?" Owen, a backend developer, reached that question while setting up Claude Code. He had two wishes: a check that runs whenever a file is saved, and advice on API design that appears when he discusses new endpoints.

The question is the dividing line between hooks and skills. Claude Code hooks are event-driven: they are automated operations that fire on events such as file saves or tool calls. Skills are request-driven: they are sets of instructions that activate based on what the user is asking.

Owen's check on save is tied to an event, so it is a hook, and it doesn't depend on the topic of his request. His API design advice is tied to the subject of a request, so it is a skill, loaded when Claude matches his question to it.